**The baseline run in skill-creator**

The baseline run in the skill-creator skill (anthropics/claude-plugins-official) is the comparison run launched beside each with-skill test. It uses the same prompt, but its setup depends on context. When a new skill is being created, the baseline has no skill at all and saves to `without_skill/outputs/`. When an existing skill is being improved, the baseline is the old version, which is snapshotted before any editing:

```
cp -r <skill-path> <workspace>/skill-snapshot/
```

The baseline subagent is pointed at that snapshot and saves to `old_skill/outputs/`.